**Worked example: following one product through a content brief**

The GitHub repository anthropics/knowledge-work-plugins holds Anthropic's Small Business plugin, whose content-strategy skill comes with a sample case. A vintage clothing boutique asks "What should I push this month?", and the skill turns the shop's sales history into a content brief. Tracing vintage leather jackets, the shop's bestseller at 27% of revenue, shows how the brief handles a product.

**Step 1: a place under "Push hard (next 30 days)".** Jackets share this part with 90s band tees, a category with rising momentum. Both entries have the same three fields. For jackets they read:

- What to say: "Built to last. Investment pieces with character." (customer testimonials about durability)
- Recommended angle: a behind-the-scenes sourcing story and care/styling tips
- Timeline: start mid-April for the May peak

The band tee entry proposes the angle "Which era are you? 1990s vs 2000s collector's guide".

**Step 2: a later role in seasonal planning.** For the November–December peak, the brief positions jackets as holiday gifts and schedules gift guides for October, ahead of the season. It prepares for the July–August slowdown in the same way, with clearance content planned for May/June and a possible flash sale in early July to drive slow-season traffic.

**Step 3: sign-off, then production.** The owner reviews the completed brief and is asked, "Does this feel right? Anything to adjust?" After approval, the brief moves to the `social-content-engine` skill, which produces the next 30 days of social posts, emails and graphics.